If the key in a script starts with `sk-ant-admin01-...`, it is a Console Admin API key, and the script cannot use it to call the Claude Enterprise Analytics API. The fix is a different credential from a different place. In claude.ai, an Enterprise Admin API key is created with the `read:analytics` scope selected, and a key of that kind is what Anthropic calls an Analytics API key.